**Why swapping in `claude_apps` can break an hourly project report**

An hourly report grouped by `claude_project_id` and one project tag is valid for up to 3 days when there's no other dimension. Change that tag to a chat and session tag and the same request returns `400`. In Claude Platform's Usage and Cost Analytics API (beta header `analytics-usage-cost-2026-08-24`), `tags.claude_apps[<key>]` shares the project tag limits with two differences, and this is one of them: alongside `claude_project_id`, `1h` and `1m` are out, and `time_bucket_width` has to be `1d` or omitted.